Two technicians, Sam and Farida, have separate accounts on one Windows lab computer. Sam lets sandboxed commands read parts of his user folder and assumes that this applies only to commands he starts. Farida asks whether hers are covered too.

They are. In Anthropic Sandbox Runtime (srt) on Windows (alpha), the sandbox account and the sandbox group exist once per machine, not once per user, and the profile read grant is a grant to that group. Once any user's profile is granted, sandboxed commands started by any local user who can use the sandbox can read that profile's listed directories. By running a sandboxed command, Farida could read Sam's per-user tools, the configuration files the grant lists and any directory he added with `--include`. Write grants kept on project roots behave likewise: her sandboxed session can read Sam's kept root, though not write it.